In ninety minutes, an event producer meets a venue manager to review their contract. What he needs to remember is scattered across email, chat, a shared document and notes from last time.

Anthropic's Claude Cowork product guide shows Claude Cowork handling this kind of meeting preparation. Its example prompt lists four things to gather: the most recent Gmail thread with the person, the last two Slack exchanges, a shared Google Doc identified by its title, and calendar notes from the previous meeting. It then asks for a one-page prep doc.

The result threads together the relevant context from each place and links back to the originals. The guide also says Claude Cowork will report anything that was inaccessible, for example if Gmail isn't connected yet, so the producer would learn that his email was missing from the prep doc.